**Am I right that the variance commentary skill in Claude's Fund Admin plugin only compares the P&L against last month?**

That understates it on two counts. The `variance-commentary` skill in the Fund Admin plugin covers balance-sheet lines as well as profit-and-loss (P&L) lines, and it makes two comparisons: current versus prior period, and current versus budget.

What it writes is flux commentary, meaning a written explanation of why a line changed. It does so for every P&L and balance-sheet line that is over threshold, so the threshold determines which lines get commentary. For each such line, the driver of the variance is explained from the underlying activity. The skill is intended for month-end close.